A game studio is building a story assistant that keeps world-building notes in folders between sessions. The developer's first folder listing dumps every nested file with raw byte counts, hidden files included. Claude's memory tool has a recommended format for this reply, which the client-side handler returns when the `view` command targets a directory:

```text
Here're the files and directories up to 2 levels deep in {path}, excluding hidden items and node_modules:
{size}\t{path}
{size}\t{path}/{filename1}
{size}\t{path}/{filename2}
```

Four rules shape the list. It goes no more than 2 levels deep. Sizes are human-readable, such as `5.5K` or `1.2M`. A tab character, written `\t` above, separates each size from its path. Hidden items, meaning files that start with `.`, are left out, as is `node_modules`. The developer returns this text in the `tool_result` block.